**Comparison: what Claude does and what people decide at Pacific Community Ventures**

Pacific Community Ventures (PCV), a Bay Area community lender, uses Claude across its work. The uses run from a voice survey tool that collects candid feedback from workers to an underwriting co-pilot, which was in early development in June 2026. That month Chief Data Officer Sachi Shenoy and CEO and President Bulbul Gupta told Anthropic how they divide the work between Claude and staff.

| | Lending (as Shenoy described it) | Research (as Gupta described it) |
|---|---|---|
| Claude's part | It pulls the qualitative signals out of an application and quantifies them so they can feed PCV's financial model. | It helps PCV reach many more people. |
| The staff's part | Underwriters keep the judgment about each applicant. | People on PCV's team do the analysis and decide what the feedback actually means. |

In lending, the need for qualitative signals comes from the applicants. Shenoy said many of them have sparse financials and no credit history, so underwriters rely most on what they learn in conversation. PCV had been developing its predictive financial model with AI to augment underwriters' decisions and move capital to small business owners faster. The model "never replaces the human," she said, because "these are decisions about a person, not a credit score." She added that AI also supports PCV's impact measurement and management work.

Gupta drew the matching line for research: "Reaching more people is one thing. Deciding what their feedback actually means is the part that stays with us."